No warning arrives when a newer release of Anthropic's CI vulnerability scanner comes out, so the plugin's page is the place to look up the latest commit. That commit, written in full, belongs after the `@` in every workflow that uses the action. Referring to a branch instead is ruled out. The reason is privilege: the Claude Security GitHub Action (`anthropics/claude-plugins-official/plugins/claude-security`) runs with `sudo`.